An organization with an Anthropic commitment may be able to apply part of it to buying an agentic ERP, provided that it is eligible. The option covers a portion of the commitment and applies to Rillet, which is sold through Claude Marketplace. Prospective buyers are directed by the listing to get in touch with the team about which path suits their organization.